**What is `vault_ids` for? I spotted it in a teammate's Claude Managed Agents request and can't tell what it does.**

That field is how credentials for an MCP server reach a session. A vault holds the credentials for the MCP server's URL, and `POST /v1/sessions` attaches it when you pass its ID in the `vault_ids` array, as in `["vlt_abc123"]`. The server itself is declared on the agent without any authentication, so session creation is the point at which the credentials are supplied. The agent named in the request must already exist.

```bash
curl -X POST https://api.anthropic.com/v1/sessions \
  -H "Content-Type: application/json" \
  -H "x-api-key: $ANTHROPIC_API_KEY" \
  -H "anthropic-version: 2026-10-21" \
  -H "anthropic-beta: managed-agents-2026-04-01" \
  -d '{
    "agent": "agent_abc123",
    "environment_id": "env_abc123",
    "async_tools": { "type": "enabled" },
    "vault_ids": ["vlt_abc123"]
  }'
```